**Q: Our Claude API code-review step labels each pull request as risky or safe, and the dashboard has a single accuracy figure. Which numbers would a more experienced team track?**

Since your eval has both positives (risky) and negatives (safe), prefer precision, recall and specificity to accuracy alone. Precision is the share of pull requests flagged as risky that really are risky. Recall is the share of the risky ones that were flagged. Specificity is the share of the safe ones that were correctly left unflagged. Accuracy folds missed risks and false alarms into one figure, so two variants with opposite error patterns can show the same accuracy. The three separate metrics show which kind of mistake each variant makes.